**Q: Did Anthropic ever put Claude Code into the business subscriptions, or is it always a separate thing?**

It did. On August 20, 2025, Anthropic announced that customers on the Claude Enterprise and Team plans could upgrade to premium seats. A premium seat includes more usage and also includes Claude Code, Anthropic's coding agent. The result is that the Claude app and Claude Code sit together under one subscription. Anthropic described the aim as letting users move between ideation and implementation, while admins get the visibility and controls they need to scale Claude across their organization. The upgrade to premium seats is done by the admins of a Team or Enterprise plan.